A platform architect at a publisher builds one coordinating AI agent that hands small jobs to helper agents. He notices that a helper meant only to format text can reach everything the coordinator can. Anthropic's guide "Zero Trust for AI Agents" calls this unscoped privilege inheritance. It occurs when a high-privilege manager agent delegates tasks without applying least-privilege scoping, passing its full access context to a worker agent that should have limited rights. Least-privilege scoping means narrowing access to what the task needs. The guide places the problem in a wider mismatch: agents often operate with elevated privileges or service accounts, and traditional identity systems designed for human users struggle to accommodate them, which creates exploitable security gaps.